**What stops an MCP notification channel?**

An HTTP timeout, a TCP disconnect or a STDIO process exit closes the connection, and a Model Context Protocol (MCP) notification subscription ends with it. Server teardown ends it too, as does deliberate cancellation by the client, which means closing the SSE (`text/event-stream`) stream over HTTP or sending `notifications/cancelled` over STDIO. No final result ever marks completion. These are the ending conditions for `subscriptions/listen` in SEP-2575 ("Make MCP Stateless", Final, created 2025-06-18), whose later amendments appear only in the current specification.